**Should I enable automatic pause on day one?**

*Just turned on risk detection for our self-hosted Claude Managed Agents. Auto-pause sounds like the safe default, so is there a reason to hold off?*

Read some findings first. Automatic pause lets the server pause an agent once a risk detection check finds three or more high-risk sessions in 24 hours, and a pause stops that agent's running sessions. Work in progress is therefore interrupted, and the agent stays paused until an administrator resumes it. Since Claude can also flag a session by mistake, the recommended order is to see what risk detection flags for your particular agents, then turn on automatic pause.